A project manager is overseeing a hotel group's move of its existing numbers to a new phone system. For a weekly status page she wants the list of ported numbers, details on one order, and the SIP groups and trunks on the account.

The Settings tag of the Zoom Phone API includes four GET operations for this porting and SIP data. The partner-built Zoom plugin in anthropics/knowledge-work-plugins lists them in its Phone reference:

```
GET /phone/ported_numbers/orders             listPortedNumbers
GET /phone/ported_numbers/orders/{orderId}   getPortedNumbersDetails
GET /phone/sip_groups                        listSipGroups
GET /phone/sip_trunk/trunks                  listBYOCSIPTrunk
```

`listPortedNumbers` lists ported numbers, and `getPortedNumbersDetails` gets ported number details for the `orderId` in its path. `listSipGroups` lists SIP groups, while `listBYOCSIPTrunk` lists BYOC SIP trunks. Each path is appended to the base URL `https://api.zoom.us/v2`.